**Where's the button to reactivate an expired Claude API key? I'd rather not update my config.**

No such button exists. Once a Developer API key expires, it can only be deleted, not turned back on. Every request made with it returns a 401 `authentication_error`.

To restore access, create a new key in the Claude Console and give it to your application. If you use the Python SDK with its default setup, that means putting the new value in the `ANTHROPIC_API_KEY` environment variable:

```python
client = Anthropic()  # reads ANTHROPIC_API_KEY
```

The expiration of the new key is set at creation and can't be changed later, so choose it with your rotation schedule in mind.